The `initial_events` sent when creating a Claude Managed Agents (beta) session are not echoed on the create response. They can be read back from the session's event list. In the Python SDK, where `seeded_session` is the object returned by `client.beta.sessions.create`, this loop picks out `user.message` events and prints their `text` blocks:

```python
for event in client.beta.sessions.events.list(seeded_session.id):
    if event.type == "user.message":
        for block in event.content:
            if block.type == "text":
                print(f"Seeded event: {block.text}")
```